**Q: I just added a notification hook to my settings file and I'm not sure Claude Code picked it up. Is there somewhere I can see what's configured before I try triggering it?**

There is a hooks browser. Type `/hooks` at the Claude Code prompt to open it. Hooks, the shell commands you've told Claude Code to run at lifecycle events, are listed there under their event names, so a new desktop notification hook appears under `Notification`. Seeing it in that list verifies the configuration you added to your settings file. When you've finished checking, press `Esc` to leave the browser and return to the CLI, where you can test the hook.